To change one part of an agent's multiagent settings in Claude Managed Agents (beta), a developer doesn't have to resend the rest. Omitted keys hold on to their stored values, because the server merges the incoming block into the saved one at each level of nesting. Two conditions apply. The agent must already have a `multiagent` block of type `multiagent_20261001` and the `agents.update()` call must send that same type, and each object included in the call, nested ones too, must carry its own `type` field.